The fix for the Claude API restrictions on Claude Managed Agents (beta) cloud sandboxes with `limited` networking is to find the affected calls and move them out of the sandbox. One workaround must be avoided. Where sandbox code uses a key from another Claude organization, do not replace it with an API key or access token from the session's organization, which is the organization that runs the session.